**Append-only proofs are independent of the signing key**

The append-only proof from a saved checkpoint to a newer one in the Access Transparency transparency log (beta) does not depend on which key signed the saved checkpoint. A signing-key rotation therefore leaves saved checkpoints usable as starting points. Every checkpoint commits to the log's whole history, so after a rotation you verify one checkpoint signed by the new key and a consistency proof reaching it from your saved one. Those two checks also cover all earlier entries.